Deciding which team or person owns a given ticket is a job that can be handed to an agent. The Agent SDK workshop (anthropics/agent-sdk-workshop) proposes doing it with a single sub-agent, `classifier`, and two tool categories that its library already contains, `support` and `knowledge`. The agent examines the ticket and picks the owner, and the workshop names this idea Escalation router.